**Q: Our project tracker has "EFS approved" as the final milestone for rolling out Enterprise Frontier Safeguards. Is anything missing from that plan?**

Two milestones are missing. Anthropic's approval of an Enterprise Frontier Safeguards (EFS) application makes your company eligible, and it does nothing more than that. EFS stays off until your company has accepted the EFS terms and has set up a workspace, so add both as tasks after the approval.

On Claude Platform, assign the terms to someone with the authority to commit the company, because you can't undo the acceptance yourself. EFS is in beta and is available under your agreement with Anthropic.